An instructor preparing a lab has cloned Anthropic's anthropics/cwc-workshops repository and wants students to get the phase 3 todo app running, see its results page in a browser, and also run the checks from a terminal with no browser open.

For the Verifiable React sample, in `how-we-claude-code/phase-3-verify`, the commands are these:

```
bun install
bun run dev
bun run verify
bun run typecheck
```

After `bun install`, `bun run dev` serves the app at http://localhost:5199 and the verification dashboard at http://localhost:5199/verify. The command `bun run verify` runs the full verification matrix headlessly, using vitest and jsdom, so students can see results without opening the dashboard. Types are checked separately with `bun run typecheck`.